**Paying for image removal once per batch**

Dropping the oldest picture whenever a new one arrives rewrites history again and again, and a Claude API model with preserved thinking (Opus 5.5+, for example) loses the `thinking` that follows each rewrite. Removing a larger batch leaves room for several more images before the next removal. The selection must be computed deterministically from the append-only history. This design, an unavoidable client-side cap that strips to the cap minus a headroom, still costs reasoning at every crossing, but only once per N images.